The `self-hosted-sandboxes/` quickstart runs Claude Managed Agents sessions on hardware you control. A self-hosted environment works as a queue: a host process polls it with the environment key and starts one short-lived Docker container for each session it claims. The `docker/` variant is the all-CLI baseline. The `docker-memory/` variant runs the Python SDK worker inside the container, so each session mounts a memory store at `/mnt/memory` and syncs it back, and it uses a per-session token to keep the environment key out of the containers.